**Q: Oops, I started a full data collection in Tres Finance and now I want to stop it. Can the Claude Code skill that launched it cancel it for me?**

Cancelling a running commit, Tres Finance's term for an on-chain data collection run, is out of scope for the tres-data-collection-commit skill in the TRES Finance plugin for Claude Code. That skill triggers commits through the `triggerCommit` mutation and does not handle stopping them. If you ask to cancel, the skill tells Claude to mention that `killCommits` exists. It also has Claude offer to hand the request off to another skill or to the TRES UI.